**Question:** Long chat, prompt caching on. The first thirty turns were brainstorming names, and now the user wants an architecture review. I thought effort had to be one value for the whole conversation. Am I stuck?

**Answer:** You aren't. The Claude API has per-message effort, and it's the feature to use when the right depth of thinking changes partway through a cached conversation, as it does in your move from naming to architecture.

Effort is the main control for adaptive thinking, in which Claude determines on each request whether to reason and for how long. Each level changes how often and how deeply Claude thinks. The same feature applies in the other direction, when hard work gives way to light turns.